**Recovering from a Claude Tag disconnect**

Claude Tag's disconnect message, posted in a Slack thread when the session's machine stops mid-turn, tells you what to do next. If it names a waiting time, wait that long. Mention `@Claude` in the same thread if Claude hasn't posted by then, or if the message asks for a mention. Claude then runs the interrupted step again. Look over the files and drafts from before the disconnect, and have Claude redo whatever is missing.